A developer may want to raise the output limit, force a tool call, lower effort or turn streaming on for a single turn of a Claude API conversation that replays thinking blocks. None of these adjustments fails the preserved-thinking prefix check, which detects edits to what precedes a thinking block. As of today the comparison leaves out `stream`, `tool_choice`, `max_tokens`, `output_config` with its effort setting, `stop_sequences`, `service_tier`, `metadata`, sampling parameters such as `temperature`, and even the `thinking` configuration.